**Does updating the agent fix a session that has already started?**

No. In Claude Managed Agents (beta), changes to an agent reach new sessions only, so a session created earlier keeps the tools it had. Say a session still holds `web_search` and you want it gone. Make sure the session is `idle`, then send the complete list of tools it should have from now on, since what you send replaces the entire `tools` array. The operation is an update to that session's tools, separate from the agent update.